**`hosts`, `ports`, `methods` and `path_patterns` in Claude Tag**

`hosts`, `ports`, `methods` and `path_patterns` are the lists that can be sent in the `match` object of a domain entry, an allow or block rule in a Claude Tag Bundle. An entry matches a request that fits at least one item in every list. `hosts` is required for allow and block entries alike, and `ports` holds numbers from 1 to 65,535. Ruby spells `methods` as `http_methods`; `path_patterns` is `pathPatterns` in Java and PHP and `PathPatterns` in C# and Go. The Claude Tag API is beta and Claude Enterprise only.

```json
{"hosts": ["example.com"], "ports": [443], "methods": ["GET"], "path_patterns": ["^/docs/"]}
```